Connecting an MCP server to an agent in the Claude Managed Agents beta involves two entries linked by a shared string. The server is declared in `mcp_servers` with a `name`, and the toolset entry must repeat that name in `mcp_server_name`. These Python values, passed when creating the agent, pair up on `github` and skip confirmation through the `always_allow` permission policy:

```python
mcp_servers = [
    {"type": "url", "name": "github", "url": "https://mcp.example.com/github"},
]
tools = [
    {
        "type": "mcp_toolset",
        "mcp_server_name": "github",
        "default_config": {"permission_policy": {"type": "always_allow"}},
    },
]
```